A payroll software company sorts its help inbox with a long list of keyword rules. Any message containing "refund" goes to billing, even when the customer is really reporting a login failure. Volume has grown, and a developer named Tomas spends his Mondays patching the rules by hand.

On Claude Platform, this job is called ticket routing: classifying each customer support ticket and sending it to the right destination. Claude can do both parts at scale, which suits an inbox that has outgrown manual upkeep. Tomas would have Claude classify each incoming ticket and route it to a team such as billing or technical support. Anthropic's ticket routing guide, one of its production guides for common use cases, is where he should begin. It covers best practices for using Claude to classify and route customer support tickets at scale.